Three offices of an architecture group are moving to new buildings. The facilities coordinator wants the addresses and locations on file for emergency services in each office's Zoom phone system updated by script, since each office is a separate sub account.

These APIs sit under `phone:master`, the classic Zoom OAuth scope (a named app permission) described as "View and manage all sub accounts' Zoom Phone information". The Zoom plugin for Claude in anthropics/knowledge-work-plugins documents the list in its classic scopes reference.

For addresses, the scope covers "Add an emergency address", "List emergency addresses", "Update an emergency address" and "Delete an emergency address". For locations, it covers "Batch add emergency service locations" and "Update emergency service location". After the move, the coordinator can check the picture with "List nomadic emergency services users", "List tracked locations" and "List real time location for IP phones".